**I use a few skills and connectors with Claude. Am I right that they now work in the Chrome side panel too, and that those chats get saved?**

Yes on both counts. Anthropic announced on August 12, 2026 that the side panel of the Claude in Chrome browser extension runs as a Claude Cowork session, and three things follow from that. Conversations held in the side panel are saved to your history. Your skills and connectors work in the browser. A task that you start in a browser tab can also be finished in the Claude desktop, web, and mobile apps. At the announcement, the new panel was available on Max and Team plans and was rolling out to Pro users over the following weeks.